The Fireflies connector for Claude lists tools that act on meetings: `fireflies_share_meeting`, `fireflies_revoke_meeting_access`, `fireflies_move_meeting`, `fireflies_update_meeting_privacy`, `fireflies_update_meeting_title` and `fireflies_create_soundbite`. Its transcript tools include `fireflies_create_meeting_from_transcript`, `fireflies_add_transcript_part` and `fireflies_get_transcript_parts`. The connector's description says Claude can share a meeting, remove access, move it to a channel, change its privacy or title, clip a soundbite, or bring in a transcript from another app.